**Sent an org invite with a mistake in it. How do I edit it from TypeScript?**

The Anthropic TypeScript SDK gives invites no update method. The methods on `client.organization.invites` are `create`, `retrieve`, `list` and `delete`. For one existing invite, you can read it or delete it, each by passing the invite ID alone:

```ts
// GET /v1/organizations/invites/{invite_id} -> OrganizationInvite
client.organization.invites.retrieve(inviteID);

// DELETE /v1/organizations/invites/{invite_id} -> InviteDeleteResponse
client.organization.invites.delete(inviteID);
```

Both calls target /v1/organizations/invites/{invite_id}. The GET made by `retrieve` returns an `OrganizationInvite`, and the DELETE made by `delete` returns an `InviteDeleteResponse`. A new invite comes from `client.organization.invites.create({ ...params })`, which sends POST /v1/organizations/invites.